Salesforce President and CTO Muralidhar Krishnaprasad described his company's results on Office Hours with Boris Cherny, in a claude.com episode about Salesforce engineers running agents with Claude Code. He said: “In a matter of a month or two we could clearly see the output go up 2x, with quality being higher. It’s not 2x more bugs or 2x more issues.”